A developer at a small telehealth startup has been asked to put live video meetings inside the company's native Windows desktop app, and her first question is where to get the library files. The Windows Meeting SDK skill (`zoom-meeting-sdk-windows`), part of the partner-built Zoom plugin in Anthropic's knowledge-work-plugins repository, answers it in the first step of its quick start. The Zoom Meeting SDK for Windows, a native C++ SDK for embedding Zoom meetings in desktop applications, is downloaded from the Zoom Marketplace at marketplace.zoom.us. It arrives as an archive named with this pattern:

```
zoom-meeting-sdk-windows_x86_64-{version}.zip
```

The `{version}` part stands for the release she downloads. She extracts the archive, and its contents are what the next step of the quick start copies into her project folder.